Staring at a settings file with no mail entries, the developer of a cinema seat-booking assistant wants a template for alert emails that carry a clickable link.

Self-hosted Claude Managed Agents takes two sections for its risk detection emails:

```yaml
mail:
  host: smtp.example.com
  from: cma-server@example.com
  recipients:
    - alerts@example.com
  username: mailer
console:
  url: https://cma.example.com
```

`host` names the SMTP server, `from` is the sender, `recipients` lists who gets each alert, and `username` is the name used to sign in. The emails link to the address in `console.url`. The password isn't in this file; it goes in the environment as `CMA_MAIL__PASSWORD`.

Before pasting, he searches the file for `console`. If that section exists, he adds only `url` to it, because the server doesn't start when the file has two `console` sections.